# Troubleshooting `inference_geo` on Claude Platform

The `inference_geo` parameter sets where Claude runs inference: `"us"` requests US-only inference, and `"global"` is the default.

## A request returns a 400 error after the parameter is added

Check the model version. Models earlier than Claude 4.6, such as Claude Opus 4.5 and Claude Haiku 4.5, don't support `inference_geo`, and including it produces a 400 error. Remove the parameter for those models, which always bill at standard pricing, or move to Claude 4.6 or later.

## Token charges are 10 percent above list price

On Claude 4.6 and later models, this is expected with `inference_geo: "us"`. A 1.1x multiplier covers every token category: input, output, cache writes and cache reads. Claude Haiku 5.5 also applies it to the higher prices charged for prompts over 100,000 tokens. Global routing uses standard pricing.

## The multiplier doesn't match the cloud bill

The rule depends on the platform. The first-party Claude API, Claude Platform on AWS and Claude Models on Google Cloud (Anthropic managed) all apply 1.1x. Amazon Bedrock and Claude Models on Google Cloud (Google managed) are partner-operated and have independent regional pricing, so use their own price lists.

## A Claude in Microsoft Foundry deployment shows the same increase

Look at the deployment type. Deployments hosted on Azure can use US Data Zone Standard, which keeps inference within the United States. It is the equivalent of `inference_geo: "us"` on the Claude API and is billed with the same 1.1x multiplier.